A multiplayer game uses Claude to write character dialogue. Its developer wants detailed output from the Anthropic TypeScript SDK on a laptop and only failures on the live servers.

The SDK offers five log levels for this. From most to least verbose, they are:

- `'debug'` shows debug messages, info, warnings and errors.
- `'info'` shows info messages, warnings and errors.
- `'warn'` shows warnings and errors, and it is the default.
- `'error'` shows only errors.
- `'off'` shows no log messages.

A client with no level configured runs at `'warn'`, so both environments currently see warnings and errors. The developer picks `'debug'` for the laptop and `'error'` for the live servers, using the `logLevel` client option:

```typescript
const client = new Anthropic({
  logLevel: "error"
});
```

The `ANTHROPIC_LOG` environment variable can also set the level, though `logLevel` overrides it. Deprecation warnings can still appear at any level, including `'off'`.